The troubleshooting steps for `registration_pending` in the Claude Platform Plugins API are where you go when a failed upload proves to have been stored but members cannot use the plugin's skills. That error means the files were stored while the server did not finish registering the version's skills with claude.ai. An upload that failed in another way can leave registration incomplete too, and no field shows it. Rule out the version's content scan and the plugin's installation settings first.